**After a Microsoft 365 update on Windows, one of my users lost their Claude chat history. I've backed up, found the old store, and found the folder Office uses now. Can I just start renaming folders?**

Not yet. Two checks come before you swap the earlier Claude for M365 store back in. First, close every Office app again. Second, open the in-use `Default\IndexedDB` folder, the one inside the `--user-data-dir` folder that Office is currently using, and look for any name that ends in `.bak`.

A `.bak` name means that folders from an earlier swap are still there. In that case stop, and don't rename or copy anything. Continue only when Office is fully closed and no name in that folder ends in `.bak`.